An identity that calls models successfully on Claude Models on Google Cloud (Anthropic managed) may still be refused with a 403 on a path beginning `/v1/organizations/`. Holding `roles/claude.user` explains this, as organization-level routes require `roles/claude.admin`. When other calls draw a 403 too, Google may again be the one refusing: the caller may have neither role, or the project may not have the `claude.googleapis.com` service enabled.